**I remember the AfterShip Channels for TikTok Shop plugin for Claude having separate tools for checking the billing plan and the affiliate plan. Have I got that right, and what else goes with them?**

You remember correctly: `check-billing-plan` and `check-affiliate-plan` are two distinct tools on the plugin's Claude marketplace listing. A third tool of the same kind, `check-onboarding-status`, completes the set of status and plan checks. AfterShip Channels for TikTok Shop also lists three more affiliate tools, where affiliate refers to promoting products through creators and influencers. Those are `enable-affiliate-store`, `get-affiliate-skill` and `get-affiliate-listings`.